Most nights, a true-crime documentary research assistant resumes cleanly after its long history is condensed. On a few runs it never takes the resume branch, which begins with `if response.stop_reason == "compaction"`.

The assistant uses threshold compaction (Claude Messages API, beta header `compact-2026-01-12`), which replaces older context with a summary, and it sets `pause_after_compaction` so the API stops once the summary step is over. A normal pause carries the stop reason `compaction`, and the response holds only the `compaction` block. If safeguards block the summary, the API still pauses, but the stop reason is `refusal`, so that comparison fails.

Looking for the block catches both cases in Python:

```python
paused = any(block.type == "compaction" for block in response.content)
```

This test applies to requests sent with `pause_after_compaction` on. After a refusal the block's `content` is `None`, so the assistant continues with its original messages.